# Four checks to run before you build a Claude Tag plugin pipeline

A pipeline can give a team a plugin by updating a Claude Tag Bundle, the object that supplies Claude with tools in the Slack channels and workspaces where it's attached. Settle these four points before writing any of it.

1. **Confirm that you can use the API.** The Claude Tag API is in beta and available only to Claude Enterprise organizations. Calls use an Enterprise Admin API key, and you need the Bundle's ID, which starts with `capp_`.

2. **Find out whether your organization can add plugins at all.** Some can't. The Claude Tag API has a category called organizations with restricted changes, and organizations that store data outside the US fall into it. If yours is one of them, a pipeline whose purpose is adding plugins may be unable to do its job. Removals need care too, because such an organization might be unable to add any removed plugin back.

3. **Check each plugin against the Claude Tag Bundle rules and limits.** These cover which plugins you can add, the rules for entries, and the limits. The API refuses a plugin that doesn't meet the conditions for adding plugins, so an organization that can add plugins in general can still have a particular one rejected.

4. **Decide who gets the key.** The pipeline needs `write:claude_tag` to change a Bundle's plugins. Anyone holding a key with that single scope can add a plugin, which means adding code to Claude's sessions. Keep the set of holders small.

Plan for one behavior as you design the pipeline: an update replaces the Bundle's whole plugin list and removes whatever you leave out, so each request should carry the full list from a fresh read.